A developer at a freight company runs an agent that tidies shipment records through shell commands. The operations lead wants to look at every command first, and the developer assumes that letting the server judge each call covers this.

It does not. In Claude Managed Agents, the `auto` permission policy has the server evaluate each tool call, and it is not a human checkpoint. A call that the server determines to be safe runs before any person sees it, and its effects may not be reversible. When someone must review a tool's calls before they run, that tool needs `always_ask`, which pauses for approval. The other tools can stay on `auto`:

```json
{
  "type": "agent_toolset_20260401",
  "default_config": { "permission_policy": { "type": "auto" } },
  "configs": [
    { "name": "bash", "permission_policy": { "type": "always_ask" } },
    { "name": "web_fetch", "enabled": false },
    { "name": "web_search", "enabled": false }
  ]
}
```